The new look of Claude Code's VS Code extension received several features in version 2.1.334. Queued messages gained Remove, Edit and Send now. Replies that failed on a server error, overload or lost connection got a Try again button. Text selected in a reply can be used with Quote and Side question. Mermaid diagrams appear in Claude's replies, with Show source to read their text. Session history shows a "Needs input" label for a session the user switched away from that is waiting. The command menu includes "Turn off new look…".